The Business & Product Overview in the Corp Dev tear sheet of the S&P Global tear-sheet skill is a single paragraph of 4-6 sentences. The skill tells Claude not to paste the CIQ (Capital IQ) company summary but to rewrite it. The paragraph covers core products or services and the problem they solve, technology or platform architecture at a high level, key differentiators and competitive moat, customer segments, and current strategic direction. It is written with an acquirer's lens so that overlaps and complements are easy to spot.